With no stated model preference, a Go project on the Claude API should use the recommended default, Claude Opus 5.6, whose id is `"claude-opus-5-6"`. The choice changes when someone asks for the most powerful model or names Fable: the Go SDK request then carries `"claude-fable-5-2"`, set as a string in the `Model` field.

```go
params := anthropic.MessageNewParams{
    Model:     "claude-fable-5-2",
    MaxTokens: 16000,
    Messages: []anthropic.MessageParam{
        anthropic.NewUserMessage(anthropic.NewTextBlock("Plan a database migration.")),
    },
}
```